Which HubSpot plan a business has, if any, decides how its social posts get staged. With Marketing Hub Professional or a higher tier, the preferred route applies: each post lands as a scheduled item in HubSpot's campaign queue. Without HubSpot, or on a plan below Professional, the owner instead receives a scheduling CSV to load into Buffer, Later or whatever tool they use. These two routes, in this order of preference, are defined by the social-content-engine skill of Anthropic's Small Business plugin.